**Trimming old turns is free savings, right?**

*My client deletes stale tool results from the Claude API conversation history before each call. Fewer tokens, lower cost, I assumed.*

There are two hidden costs. First, any edit to the context breaks the prompt cache from that point forward, so the cached prefix can't be reused past the spot you changed. That applies to every edit, whether made server-side through context editing or compaction, or in your own code. Second, because your edit happens client-side and touches earlier turns, it also invalidates later thinking on models that run the preserved-thinking check. If you keep pruning on the client, do it at natural boundaries, gate it on whether the model runs that check, and measure cost per task to confirm it saves anything.